**Finding unfunded trusts, titling mismatches and beneficiary gaps**

Unfunded trusts, titling mismatches and beneficiary gaps can be found by setting an estate plan beside the accounts themselves. One skill in Anthropic's Claude for Financial Advisors plugin does this by reading titling and beneficiaries at Schwab, the custodian, and at Orion Connect, Addepar, CAIS and iCapital, which are portfolio and alts (alternatives) platforms. It reports what it finds as flags ranked by priority. The skill is estate-and-tax-brief.